**I'm confused: is a "progress update" something Claude writes or something my app sends?**

Both, depending on which Claude Platform feature you're reading about. In the thinking documentation, under "Progress updates between tool calls", a progress update is Claude's own note and not a result that you send. That topic covers the models on which text before a tool call can come back as a `thinking` block, along with the related settings. With async tools on the Messages API, a progress update is a `tool_result` that your application sends for a call that's still running, after the first `status: "running"` result. Rules about merging an update's output with a newer result refer to this second meaning, the block that your code sends.